**Q: Suppose someone removes my app in their claude.ai account settings at noon. What does my server actually see, and when? We use Sign in with Claude.**

At noon, no message arrives, because Anthropic doesn't notify your app about the unlink. The refresh token stops working at once, so your next refresh for that user fails with `invalid_grant`. The other tokens last a little longer: the access token stops working within a few minutes, and the ID token stays valid until it expires, 10 minutes after issue.

When the error appears, treat the user as signed out and send them to sign in again with offline access. With tokens kept per device, let the user start that sign-in, which ends their other devices' tokens. Sign in with Claude is in beta, so behavior can change.